`run_summary` holds the statistical aggregates per configuration in `benchmark.json`, the Benchmark mode output of skill-creator in Anthropic's claude-plugins-official repository. Under it, `with_skill` and `without_skill` each contain `pass_rate`, `time_seconds` and `tokens` objects with `mean` and `stddev` fields; the schema example adds `min` and `max`. A third key, `delta`, holds the differences as strings such as `"+0.50"`, `"+13.0"` or `"+1700"`.

```json
"with_skill": {
  "pass_rate": {"mean": 0.85, "stddev": 0.05, "min": 0.80, "max": 0.90},
  "time_seconds": {"mean": 45.0, "stddev": 12.0, "min": 32.0, "max": 58.0},
  "tokens": {"mean": 3800, "stddev": 400, "min": 3200, "max": 4100}
}
```